**Q: Am I right that the corporate-legal setup interview treats the SEC's Form 4 deadline as two business days but still asks for our own target?**

Yes. The cold-start-interview skill in Anthropic's claude-for-legal corporate-legal plugin asks for your internal target for getting Form 4 filed, and adds the note "SEC requires 2 business days; internal targets are often tighter." That question belongs to the §16 reporting group in the Public Company module, which runs only if you activate it. The same group asks who tracks transactions by §16 filers (you, outside counsel, IR or a combination), whether your insider trading policy requires pre-clearance, and who approves it.